Chinwe keeps an inventory of the integrations on her company's self-hosted GitHub, including which kinds of activity each one gets notified about. The newest entry, the app for Claude Code, has an empty column.

Those notifications are webhook events. A GitHub App created by Claude Code's guided setup for GitHub Enterprise Server (GHES), available for Team and Enterprise plans, subscribes to eleven of them:

- `pull_request`
- `issue_comment`
- `pull_request_review_comment`
- `pull_request_review`
- `pull_request_review_thread`
- `push`
- `check_run`
- `check_suite`
- `status`
- `merge_group`
- `release`

Together with the app's permissions, these events cover cloud sessions, Code Review, Claude Security and plugin marketplaces. An exception applies when a GHES instance doesn't offer the `merge_group` event or the Merge queues permission: the app is then created with the manual setup, omitting both.